Months per circuit is what specialists used to spend on optimizing fault-tolerant quantum circuits, according to Anthropic, which says this work can run largely on its own when Claude does the rewriting and verifies its changes. Anthropic also points to numerical experiments whose results are set against theoretical predictions and turned into publication-ready figures. Both claims, made about Claude without a model version, come from Anthropic's page for the Claude Team plan for scientists.